The Bitly plugin is an entry in the Claude marketplace, found at claude.com/marketplace/plugins/bitly. It lets a user create, track and manage Bitly links and QR Codes directly from Claude. According to its listing, the user can do this work without switching contexts, because link and QR Code tasks are carried out in Claude itself through the tools the plugin supplies.